On a dashboard for a furniture-assembly helper built on the Claude API, one line has fallen sharply since the last deploy: the number of input tokens being reused from earlier requests. The on-call engineer's first instinct is to redeploy and hope that the line recovers.

That line is `cache_read_input_tokens`, the usage field that shows prompt-cache reads. When reads drop, the right response is to hunt down the specific invalidator, meaning the particular change that broke the cache. Doing so depends on knowing what a healthy cache loop looks like in the usage fields, so that the engineer has something to compare against.

Several candidates are worth checking against the deploy. Cache breakpoints may no longer be set, or dynamic content may have entered the cached prefix. The model may have changed, and the cache is per-model. On the Messages API, the top-level effort also shapes the rendered prompt.